**Claude for Legal has agents, skills, profiles and connectors. Which do I pick up first, and what do I customize afterward?**

Start with the agents. The README of anthropics/claude-for-legal calls them "the most common surface" and advises beginning with the ones that match your work. Each agent is named for the workflow it runs, so the name indicates whether it fits: Amendment Tracer, for example, traces how a contract has changed across its base agreement and every amendment. After choosing, the README suggests tuning three things to how your team operates. They are the underlying skill, the practice profile (the `CLAUDE.md` file that every skill reads from) and the connectors.